**Was MCP server or package-manager egress switched on or off?**

Whether an environment update allowed or stopped egress to MCP servers or package managers shows up as before-and-after booleans in `GET /v1/compliance/activities`, the Claude Compliance API feed. An unset value means that the networking mode on that side of the change lacks the setting. For MCP servers the fields are `previous_allow_mcp_servers` and `current_allow_mcp_servers`. For package managers they are `previous_allow_package_managers` and `current_allow_package_managers`. All four are optional members of the `network` entry in an `environment_updated` activity's `updates` array.